`BASH_TOOL` holds the declaration of the Anthropic-defined bash tool in the Python orchestration mode example for the Claude API, which runs `claude-opus-5-6`. It has two keys, `type` and `name`, with no description or input schema written by the developer. When the model requests a command, the application's own code executes it on the local machine. No sandbox surrounds that execution, so each command carries the permissions of the process that launched the example.

```python
BASH_TOOL = {"type": "bash_20250124", "name": "bash"}
```